Suspecting a compromise is enough reason to act without waiting for the next scheduled date. An operator of an MCP tunnel on Claude Platform, a research preview feature, should then rotate the server certificate and tunnel token immediately, and should otherwise rotate them at regular intervals. While stored, tunnel tokens and private keys belong under the organization's secrets-management practices, which is how these credentials are protected at rest.